**Reviewing a pull request that adds a `delete_skill()` helper for Claude Platform. The author says there's just one delete endpoint for skills. True?**

There are two, and they aim at different things. The Skills API offers Delete Skill, which targets a skill, and Delete Version, which targets one version of a skill:

```
DELETE /v1/skills/{id}
DELETE /v1/skills/{id}/versions/{version}
```

The first needs only the skill ID. The second needs the skill ID plus the version. In review, ask which of these the helper is meant to perform and confirm that the path matches. Two separately named helpers, one per operation, make it harder for a caller who wants to drop a single version to send the skill-level request by mistake.